Zimu Li, Member of Technical Staff at Factory, was among the early testers of Claude Opus 5.5. Li said: "Claude Opus 5.5 is the first model we'd default to at medium effort. In our testing it matched Opus 5 on high effort, while using 20 to 25% fewer output tokens." Anthropic cites the comment as a sign that its own finding about effort levels held for early testers too.